Calling Claude on Amazon Bedrock (`bedrock-runtime`) from a shell without an SDK takes three AWS credential variables: `AWS_ACCESS_KEY_ID`, `AWS_SECRET_ACCESS_KEY` and `AWS_SESSION_TOKEN`. The model is named in the URL instead of the body, and its `global.` prefix picks the global endpoint. Inside the body, `anthropic_version` is set to `bedrock-2023-05-31`. Put together as a cURL command for `global.anthropic.claude-opus-5-6` in `us-west-2`:

```bash
curl https://bedrock-runtime.us-west-2.amazonaws.com/model/global.anthropic.claude-opus-5-6/invoke \
  --aws-sigv4 "aws:amz:us-west-2:bedrock" \
  -u "$AWS_ACCESS_KEY_ID:$AWS_SECRET_ACCESS_KEY" \
  -H "x-amz-security-token: $AWS_SESSION_TOKEN" \
  -H "content-type: application/json" \
  -d '{
    "anthropic_version": "bedrock-2023-05-31",
    "max_tokens": 1024,
    "messages": [{"role": "user", "content": "What is a cloud region?"}]
  }'
```